**Q: I do web 3D work and I'm curious how Virtual Puppet Theater is put together. What's the stack, and where does Claude come in?**

Rene Hangstrup Møller's Virtual Puppet Theater, a winner at the Built with Opus 4.7 Claude Code hackathon, is based on Bun, Vite and TypeScript. MediaPipe hand tracking runs in WASM, and Three.js renders the puppet stage in 3D at 60 fps. Claude Opus 4.7 is reached through a small WebSocket server that uses the Anthropic SDK, and it drives the AI puppet's dialogue and generates 3D props on the fly. Voice input goes through the Web Speech API. ElevenLabs handles voice output, with browser speech synthesis as a fallback.